**I'm mapping out what the Fundraise Up plugin for Claude exposes. Am I right that donations, recurring plans and supporters each get the same set of tools?**

You are. Fundraise Up for Organizations, listed in the Claude marketplace, has three tools for each of those subjects, and the names follow one pattern: a singular form, a plural form and a form ending in `_stats`.

```
get_donation        get_donations        get_donations_stats
get_recurring_plan  get_recurring_plans  get_recurring_plans_stats
get_supporter       get_supporters       get_supporters_stats
```

That makes nine tools. Two more stand outside the pattern, `get_campaign` and `get_company_info`, with no plural or stats versions listed. The plugin's remaining tools are its insights tools and its search tools.